**Q: We're a fairly large company with several teams running their own AI agents. I've been asked to pick a security maturity goal from Anthropic's Zero Trust material. Which level should we aim for?**

Most likely the Enterprise tier. Anthropic's guide "Zero Trust for AI Agents" names three tiers, Foundation, Enterprise and Advanced, and says Enterprise is where most organizations should aim: if you operate at any significant scale, it represents your target maturity level. Enterprise takes the Foundation controls and adds the depth needed for larger teams, multiple agentic deployments, and environments where a single compromise carries meaningful business impact. The guide expects most organizations to find that Enterprise controls satisfy their risk tolerance, although high-risk deployments or stringent regulatory requirements make Advanced the baseline.